Intending to allow twenty dollars of spending, the developer of a bike-rental app typed `"20"` into the cost ceiling of her scheduled research agent. What she actually set was twenty cents.

In Claude Managed Agents, a deployment (the YAML that says when and how an agent runs) caps spending through its `budget` block, and the `amount` there is a quoted string counted in cents. The Field monitor quickstart shows the shape:

```yaml
budget:
  type: limit
  max_list_cost:
    currency: USD
    amount: "500"
```

Read in cents, `"500"` is $5, not $500. The block has `type: limit`, and `max_list_cost` nests the `currency` and the `amount`. To get her twenty dollars, she keeps that structure and the quotation marks and writes `amount: "2000"`.